Letting an agent call code that you run yourself takes a description of that code: what it is called, what it does, which arguments it accepts and which permission policy governs it. Claude Managed Agents (beta `managed-agents-2026-04-01`, raw HTTP) collects these as `name`, `description`, a JSON Schema `input_schema` and `permission_policy` on an object marked `"type": "custom"`. The object goes in `tools` on `POST /v1/agents`.

```json
"tools": [
  {
    "type": "custom",
    "name": "run_linter",
    "description": "Run the project linter on a file",
    "input_schema": {
      "type": "object",
      "properties": { "file_path": { "type": "string", "description": "Path to lint" } },
      "required": ["file_path"]
    },
    "permission_policy": { "type": "auto" }
  }
]
```

Once a call is allowed, you execute the tool and reply with a `user.custom_tool_result` event. The `auto` policy may first hold a call for your approval.